**Q: Our codebase has dozens of kinds of tasks, each with its own know-how. How do I give Claude Code all of that without stuffing every session full of instructions?**

Use skills, which are packaged instructions for specific task types. Anthropic's May 2026 large-codebase article explains that skills rely on progressive disclosure: specialized workflows and domain knowledge are offloaded from the session and loaded only when the task calls for them, so they don't compete for context space the rest of the time. Anthropic offers two examples. A security review skill loads when Claude is assessing code for vulnerabilities. A document processing skill loads when a code change is made and documentation needs to be updated.